**A test is failing and the reason is unclear**

A red test doesn't always reveal which file holds the bug. Knowing only the test's location is enough to start, because a prompt such as "the tests in tests/auth.test.ts are failing, can you figure out why and fix them" hands the investigation to Claude Code, Anthropic's coding agent. Starting from the test, the agent traces execution through the modules being tested until it finds the mismatch, then suggests an edit. Approval comes next from the developer, followed by a re-run of the test suite that confirms the fix.